**Q: What kinds of systems can Claude Tag connect to through Federated agent access? And does Anthropic set the permissions?**

There are four connection types, named for what accepts Claude's short-lived identity token:

- **Gateway**: a service you run in front of internal APIs.
- **AWS role**: AWS, through an IAM OIDC identity provider.
- **Google Cloud identity**: Google Cloud, through a workload identity pool.
- **Authorization server**: your own OAuth 2.0 authorization server.

Permissions stay with you. With all four types, the system on your side decides what the Claude Tag agent may do in your systems. Anthropic issues and signs the token that identifies the agent, and your side determines what that identity is allowed to do.